**How much can tuning save without losing a single case?**

Amara's startup prototyped its invoice-dispute agent on the most capable settings available. Her cofounder asks what saving is realistic with no drop in accuracy, and whether her ten test cases prove anything.

The Claude Cookbook guide "Cost Optimization on the Claude API" (August 2026) offers a reference point. For its claims-adjuster agent, with a 100% pass-rate bar, the Pareto-optimal configuration (the cheapest that still met the bar) was Sonnet at medium effort with an explicit prompt-cache breakpoint on the system block. That was a 13x cost reduction from the unoptimized Opus High baseline. The figure belongs to that mock workload, so Amara needs her own measurements.

Ten cases are too few for a launch call. Before a production decision, the guide recommends around fifty eval cases and at least five trials per configuration to minimize nondeterministic variance.